An old turbine-control codebase at a wind farm operator is being retired, and the team wants Claude to consult it without changing it. The developer submits it as view-only, and the Claude Tag API (beta, Claude Enterprise organizations only) answers `400`:

```text
read_only_repositories: the bundle grants write access to what an entry names; send `repositories` too; `details.repositories` lists each one
```

The code is `repository_writable`. The update to the Bundle held only `read_only_repositories`, while an added entry names a repository that the Bundle grants write access to. Two ways out exist. Sending both lists, `read_only_repositories` together with the write access list `repositories`, makes the repository read-only, which is the goal here. Removing the entries shown in `error.details.repositories` keeps write access as it is.